**Scenario: one lead agent, many small helpers, one model**

A developer builds a research tool on Claude Opus 5.6 with the Messages API. A lead agent plans the work, and subagents (short helper calls) carry out simple lookups. Both roles can use `claude-opus-5-6`, because effort, the parameter that governs how many tokens Claude spends, is set per request in `output_config.effort`. A request without it gets the model's default level.

```python
client = anthropic.Anthropic()

def ask(prompt, effort):
    return client.messages.create(
        model="claude-opus-5-6",
        max_tokens=4096,
        messages=[{"role": "user", "content": prompt}],
        output_config={"effort": effort},
    )

plan = ask("Plan a comparison of three message queues", "medium")
note = ask("List the open questions in this plan: ...", "low")
```

The lead agent begins at `medium`. That is the Claude Opus 5.6 default and its recommended starting point, set explicitly before other levels are tested on real tasks. Adaptive thinking is always on for this model, which makes effort the main lever on how much it thinks and what a request costs.

The general guide names subagents as a typical use for `low`, the most efficient level, which saves many tokens at some loss of capability. On Claude Opus 5.6, `low` belongs wherever quality holds. The developer checks tool behavior too, since effort reaches tool calls and function arguments as well as text and thinking, and lower effort yields fewer and terser calls.

If planning falls short, three higher levels exist, and each is used only when the quality gain justifies the cost. `high` spends whatever the task needs for excellent results. `xhigh` serves agentic and coding runs of over 30 minutes with token budgets in the millions. `max` has no spending constraint except the output token limit. Per-model recommendations override these general descriptions.